Comparing two write-ups, a logician notices that one spells out every proved special case in the body while the other does not, and asks what differs.

One possible cause is the `{PARTIALS_FIN}` placeholder in the FINALIZE BRIEF of `/math-proof:siege`, a skill of the math-proof Claude Code plugin. The steps after the rounds come as a SHORT or a FULL tail. R is the final round's number, and ESC_ROUND is the round from which, absent a complete proof or disproof, larger rounds go to higher-effort workers. The placeholder is empty in the SHORT tail and whenever R < ESC_ROUND. In the FULL tail with R ≥ ESC_ROUND, it limits "Other routes" to routes only sketched or not pursued, and requires every PROVED reduction, reformulation or special case bearing on the goal to be written out in full in the body, the most general first.